Cloudflare Workers cannot serve as the home of the Express server in the Claude Managed Agents × CopilotKit finance assistant quickstart, but Cloudflare Pages, Vercel or Netlify can hold its static frontend while any Node host runs the server. Two variables connect the halves. On the server, the CORS setting `ALLOWED_ORIGINS` names the frontend's origin. At frontend build time, the address of the server's `/api/copilotkit` replaces the default `/api/copilotkit` in `VITE_COPILOT_RUNTIME_URL`.